**Total newcomer here. Where do I go to set up my first agent with memory on Claude Managed Agents?**

There are two routes. You can visit the Claude Console, or you can use Anthropic's CLI (command-line interface), which Anthropic described as new when it announced the feature. Either one lets you deploy your first agent with memory. Memory for Claude Managed Agents is a built-in layer that lets agents learn from every session, and it was released in public beta on the Claude Platform. Anthropic also points developers to its documentation to learn more. After deployment, memory updates appear in the Claude Console as session events.